A print-on-demand shirt shop closes a job ticket as "our renderer replied" whenever a tool result passes by on the stream. After a designer interrupted the agent, a ticket closed while the renderer was still busy.

The shop's agent runs on Claude Managed Agents (beta) with async tools, making its calls from short scripts that it writes. In such a session, the client isn't the only author of `user.custom_tool_result` events. The server writes one when it closes a call, which it can do at an interrupt, and a script can send one too. When the server closes a call, it ignores the client's result, although the client's code keeps running. The shop should track what it sent in its own records, watch for the server's error result, and stop treating every such event as an echo of its reply.